**Decision guide: is trade-study-report the right skill for this request?**

Trade-study-report belongs to the Claude for Manufacturing plugin in the GitHub repository anthropics/claude-plugins-official. The questions below show when it fits.

**Does the request sound like a design choice?** The skill is meant for requests such as "which design should we pick," "compare these options," "score these against the requirements," "write the trade study," or "how sensitive is this decision to the weighting."

**Is there a filled-in matrix with results?** The skill starts from a trade study matrix (criteria, weights, options and scores) and its analysis results. It returns a scored comparison plus a decision memo in which each score is cited to its source.

**Are no systems connected?** That is no obstacle. Neither a connector nor a CAD backend is required, and the whole job runs from the matrix and pasted figures. Microsoft 365 documents can supply the matrix and results, a `design-space-explore` variant manifest is used when one exists, and a connected Oracle NetSuite or Infor M3 ERP provides cost.

**Is only a ranking wanted, without a test of the weights?** The skill tells Claude to run the sensitivity analysis every time. That analysis reports where the winner flips, which criterion the decision actually rests on, and whether some option never wins under any plausible weighting. The stated reason is that "a recommendation with no sensitivity check is a spreadsheet, not a decision."

**Does an option break a hard constraint?** It will be disqualified. Constraint compliance is checked separately from scoring, so a violation removes the option from contention and is never handled by just lowering its score.